An event type in MCP Events, a Beta extension of the Model Context Protocol, is described by the server in its response to `events/list`. Each description includes an `inputSchema` for subscription arguments, a `payloadSchema` for the delivered data, and the supported `delivery` modes. Servers should change these schemas additively over time. A breaking change shouldn't alter the existing type, and the server should publish it under a new event name.